Five coworkers at a logistics firm are traveling abroad for a trade show, and Priya, the office coordinator, has been asked to find something for their free evening. Nobody agrees on what. One wants football, another a stand-up act, and two would prefer a play or a concert. Priya needs to know whether one ticket marketplace is broad enough to cover different tastes and another country.

The figures in StubHub's Claude marketplace listing speak to that question. The listing says StubHub has over 50 million listings across 200+ countries. It names concerts, sports, theater, comedy, festivals "and more" as what users can discover, all in one place. Each of the group's suggestions falls under one of those categories. These numbers are the listing's own claims.

StubHub can be explored directly from Claude, and Priya can add it through "Add to Claude" at claude.com/marketplace/plugins/stubhub.